**How to fill in a pull request for an entry in claude-code-playground**

These steps follow `.github/pull_request_template.md` in anthropics/claude-code-playground, the GitHub repository where the Anthropic DevRel team shares Claude Code setups, skills and demos. The team is not accepting outside contributions yet, and pull requests from outside Anthropic may be closed without review.

1. Under Summary, write a sentence or two on what the pull request adds or changes.
2. Under Directory, state where the entry lives, for example `claude-code/hooks/<name>/`.
3. Turn to Pre-flight, the template's checklist. Its full version is in `_template/PREFLIGHT.md`.
4. Check the entry's name, which must contain no trademarks.
5. Fill in the Dependencies table, and confirm that every license is either permissive or flagged.
6. Make sure third-party names and assets are cleared, and list them under Third-party notices.
7. Open each code file and confirm that it carries the copyright and SPDX header.
8. Confirm that the entry runs from a clean checkout with placeholder config only.
9. Compare the entry's README with `_template/README.md`, which it must follow, and confirm that the pre-flight scan passes.

Steps 4 to 9 correspond to these three checkboxes:

```markdown
- [ ] No trademarks in the entry name; Dependencies table filled in and every license permissive or flagged; third-party names and assets cleared and listed under Third-party notices
- [ ] Every code file carries the copyright and SPDX header; the entry runs from a clean checkout with placeholder config only
- [ ] Entry README follows `_template/README.md` and the pre-flight scan passes
```

The Pre-flight list has four further checkboxes, which cover models, internal references, secrets and automation.